CCU is the abbreviation for Claude Consumption Unit. It is a unit of measure with a single job, which is invoicing on Marketplace Platforms. Customers who reach Claude through certain Marketplace Platforms see their usage invoiced as a number of CCUs and not per MTok, meaning per million tokens. Claude Platform on AWS is one example of such a platform, and Claude in Microsoft Foundry is another.